**Matching the closing check to the students' grade**

A first grader in a phonics lesson and a tenth grader analyzing a text are checked in different ways at the end of class. Reading words and spelling words is the check for K-2 phonics, while K-2 comprehension calls for an oral check or a simple written one. From grade 3 through grade 12, students answer a text-dependent question with evidence, and in grades 6-12 only, that question may be replaced by a self-assessment that revisits the opening Launch quick-write. These are the exit ticket formats that Anthropic's `k12-lesson-plan-creation` skill lays out in its ELA reference.